**Q: One of my plugin's skills tells the agent to run an npx command with `@latest`. I'm guessing the scan-plugins pin check ignores that since it's only in markdown?**

That's correct, and it is deliberate. The static pin check in the scan-plugins action from anthropics/claude-plugins-community leaves package invocations inside `skills/`, `commands/` or `agents/` markdown out of scope. Those invocations run only when an agent invokes them, and they are permission-gated. The action's README calls that a different trust shape from a session-start auto-launch. What the check does cover is MCP servers declared in `.mcp.json` or under `mcpServers` in `plugin.json`, where a runner such as `npx` with a floating spec launches registry-resolved code at session start.